App Attest is an authentication method for iOS and macOS apps that call the Claude API directly from the device. Every installation relies on Apple's App Attest service to prove that it is a genuine, unmodified build of the app the developer registered. In return, Anthropic gives that device a short-lived access token, and the usage is billed to the developer's workspace. No API key ships inside the app, and the developer has no proxy to run. Apps adopt it through the Claude for Foundation Models Swift package, which is in beta.